An engineering manager is under pressure from the commercial side, which wants a screen showing customers their data and also wants faster prep before contracts come up again. His developers can't ship the polished version soon. Anthropic's case study shows how OpusClip, an AI video clipping company, handled both needs with Claude Code. The company delivered a customer dashboard prototype with real data in one week, which bought the engineering team time to build the production version. The prototype was a stopgap, not the final product. Separately, renewal brief preparation fell from hours to minutes per account. That process became fully automated, and its output is visible in HubSpot.